**Seeing what this session has cost so far**

Dana freelances and pays for Claude Code herself through an API key, which is billed per token. Two hours into reworking a client's checkout flow, she has been guessing her spend by tallying messages on a sticky note.

Claude Code has a command that replaces the guesswork. Typed at the prompt, it shows the running spend for the session she is in:

```
/cost
```

The figure covers the current session, so it answers her question of how much this stretch of work has cost up to now. The command is meant for people using an API key, and it matters for them because pay-as-you-go use has no hard stop: the account is charged for what it uses. Dana can run `/cost` between steps and decide whether to continue.